**Code sessions on a remote machine with an AWS or Google sign-in**

Mei trains forecasting models on a Linux server, and her code and data stay there. She signs in to Claude Desktop through AWS IAM Identity Center under her company's third-party (3P) deployment, and she wants Claude to work on the server directly.

Claude Desktop v20.12914.0 (2026-12-31) added Code sessions over SSH to Linux and macOS hosts for 3P users who sign in with AWS IAM Identity Center or Google. Mei's server qualifies, and she has to sign in on the host too, in addition to her sign-in on her own computer.

One setup skips the second sign-in. With Claude Models on Google Cloud (Anthropic managed) and default scopes, Claude Desktop sends its sign-in token to the hosts that the administrator allows, so users don't sign in on those hosts.